**Following one scanned page through Claude, stage by stage**

The page is A4, scanned at 130 DPI, 1075×1520 pixels. The model is on Claude's standard resolution tier.

**Stage 1: counting.** Claude prices an image in visual tokens with `⌈width / 28⌉ × ⌈height / 28⌉`. The width rounds up to 39 patches and the height to 55, for a total of 2,145 tokens.

**Stage 2: resizing.** Both sides are shorter than the 1,568 px edge limit, yet 2,145 exceeds the tier's 1,568-token budget, so the page shrinks to 924×1307. A high-resolution-tier model, with 4,784 tokens available, would skip this stage and return coordinates that map straight onto the original.

**Stage 3: padding.** The bottom and right edges are extended to the next multiple of 28. Since 924 already is one, only the height grows, giving 924×1316. This stage applies to every image, resized or not. Claude perceives the padded version, but the extra rows carry no content.

**Stage 4: answering.** Asked for a signature line, Claude returns, say, `(462, 1300)`. That is a pixel position in the resized image, counted from `(0, 0)` at the top-left, with x running right and y running down.

**Stage 5: mapping back.** The upload was not pre-resized, so the point must be rescaled, here in Python:

```python
x, y = 462, 1300
orig_x = x / 924 * 1075    # 537.5
orig_y = y / 1307 * 1520   # about 1511.9
```

The divisors are the resized dimensions. Dividing by the padded height of 1316 would give about 1501.5, roughly ten pixels too high on the page, and would scale every other y value slightly as well.